**Stopping a recurring post during an office closure**

An operations manager notices that Claude keeps posting a scheduled summary in a channel whose team is away for two weeks. She wants it quiet for now and back later, without rebuilding it. As an Owner of the Claude organization, she can do this from the **Scheduled work** tab of the Claude Tag **Activity** page at `claude.ai/admin-settings/claude-tag/audit`.

That tab lists the routines, meaning Claude's scheduled work, set up in channels across the whole organization. She narrows the list with the **Scope** filter, finds the summary's row and opens its **⋮** menu. The menu offers actions such as **View details**, **Pause** or **Resume**, and **Delete**. She checks **View details** to confirm it is the right routine and chooses **Pause**. When the team returns, she picks **Resume** from the same menu. **Delete** is there for a routine nobody needs anymore.